**InvalidIdentityToken for a Claude Tag AWS role**

`InvalidIdentityToken` is a CloudTrail error code that can appear on the `AssumeRoleWithWebIdentity` event when Claude Tag's federated agent access signs in to an AWS role. It points to the IAM OIDC identity provider. Confirm two settings there. The provider's URL must be exactly `https://identity.anthropic.com/agents`, with the `/agents` path kept; AWS shows the URL without the `https://` part, which is expected. The provider's audience list must also include `sts.amazonaws.com`.